A musician using an instrument-resale assistant types "it has a cracked bridge" while the agent is busy with the shop's catalog function and a web search for prices. The app tacks that remark onto the function's result, and the Claude Messages API answers with a 400 error. Web search, a server tool that the API runs, was still waiting, and content after the `tool_result` blocks ends Claude's turn too soon. Queue the remark, keep continuing the turn, and send it once `stop_reason` is neither `tool_use` nor `pause_turn` (a server-tool loop at its iteration limit). In Python:

```python
if response.stop_reason not in ("tool_use", "pause_turn"):
    messages.append({"role": "assistant", "content": response.content})
    messages.append({"role": "user", "content": "It has a cracked bridge."})
```

The remark goes in as a new user message in the same `messages` list.